**Q: Unanticipated problems in the clinical-trial-protocol skill: who gets told, and how fast?**

Protocol Section 8.4, as laid out by the clinical-trial-protocol skill in Anthropic's anthropics/healthcare repository, sets three reporting lines for an unanticipated problem, which is an unexpected, related or possibly related incident suggesting greater risk of harm than previously known. The IRB receives a report within the timeframe that the IRB itself specifies, typically 5-10 days. The sponsor receives a report within 24 hours. FDA reporting is not automatic: the sponsor determines whether it is required. The 5-10 day range is only a typical figure, and the IRB's own timeframe is the one that applies.